A bootstrapped founder making a newsletter-research agent expects to be sent off to configure spending caps before anything runs. With the launch-your-agent skill, a Claude Code skill in Anthropic's anthropics/launch-your-agent repository for building on Claude Managed Agents, that detour does not happen. The skill has no spend-limit step, and nothing of the kind is required in the Console. Its only quiet cost default is the iteration bound on the Outcome, the primitive that holds the definition of done:

```
max_iterations: 3
```

The skill's guidance is simply to mention that runs cost cents. She should understand that this setting bounds iterations, and that the skill does not walk her through setting a spending limit.